Comparing QuickDesign's video upscalers takes one CLI command, which filters costs by the `video_upscale` category:

```bash
quickdesign cost --category video_upscale
```

The comparison is useful because the Topaz model, `topaz-video-upscale`, has a similar sibling that is priced differently. According to the QuickDesign skill in the claude-plugins-community repository, that sibling follows its own cost ladder and adds a `pro_multiplier`; its slug is `bytedance-video-upscale`.